**Which Vault login should my Managed Agents server use on Docker Compose, and what if we use some other auth method?**

On Docker Compose, choose `approle`. In the HashiCorp Vault `secret_store` settings of a self-hosted Claude Managed Agents server, `approle` suits Docker Compose, a plain host and the server Helm chart. The server authenticates with the value of `role_id` plus a secret ID that it reads from the file named in `secret_id_file`:

```yaml
  approle:
    role_id: <role-id>
    secret_id_file: /run/vault/secret-id
```

If your Vault uses a login method other than AppRole or Kubernetes, `token_file` handles it. Run Vault Agent next to the server, have it write its token to a file, and point the setting there:

```yaml
  token_file: /run/vault/token
```

Both snippets go inside `secret_store`, and only one login method may be set.